An influencer content reviewer, an automated project tracker and a thought partner that pressure-tests half-formed problems were among the things built with Claude Cowork at Miro, which is building a collaborative workspace where agents and teams converge. Anthropic spoke with three of the Miro champions doing this building: Betty Woods (Scaled Success Lead for Global Programs), Nicole Judson (Influencer Marketing Manager) and Kate Hostetler (Senior Product Marketing Manager). Their answers appear in the customer Q&A titled "How Miro's champions run their week with Claude Cowork."